Three to four sentences are allotted to summarizing an account: the status of the relationship, the key opportunity, the primary risk and the recommended priority. Below that summary sits a field-and-value table listing Industry, Size, Domain, CRM Owner, Opp Stage, ARR (annual recurring revenue) and Scores. These are the Executive Summary and Account Overview sections of the plan template in `generate-account-plan`, a command of the partner-built Common Room plugin in anthropics/knowledge-work-plugins.